**Q: Some streamed refusals from Claude roll over to my backup model and others just stop, with the same config. Is the middleware flaky?**

That pattern has a known cause. The client-side fallback middleware, a beta SDK feature that retries refused requests on models you list, has an extra requirement in a stream: it needs a credit token to continue. Some refusals come without one. When that happens, the stream finishes in a refusal even though unused models remain on your list.

The affected cases differ by SDK, so check the client-side fallback reference for your language. For a stream that ended this way, send the request again without streaming, or deal with the refusal in your own code.